**Q: We want to design binders against a human drug target with Binder Gauntlet. Which access tier does that fall under?**

It runs on the Standard Use grant. Binder Gauntlet is the skill for designing and checking de novo miniprotein binders in the anthropics/life-sciences repository. Its guide, `binder-gauntlet/README.md`, describes de novo binder design against a human therapeutic target with open-source tools as mainstream discovery computational biology, covered by the Standard Use grant of the program it runs under. The guide names two published categories as the closest: "Drug and countermeasure discovery and preclinical support" and "Bioinformatics, computational biology, and research data infrastructure". Those categories do not settle your case, however. The use case your organisation declared and had approved decides whether your own work is in scope. If you are unsure which category to use, ask your program contact.